**So I send just the new plugin's ID to Update Bundle Plugins and the Claude Tag Bundle keeps the rest, like a patch?**

It doesn't keep them. A list in `plugin_ids` becomes the Bundle's whole plugin list, and each plugin you omit is removed. In the beta Claude Tag API (Claude Enterprise only), the body works this way:

- A list of IDs replaces the current list, with repeats ignored.
- An empty list or `null` clears every plugin.
- Leaving `plugin_ids` out changes nothing.

The body takes no other field, and including one returns `400`. Send the existing IDs together with the new one, because a removed plugin can't always be added back.